**What is "computer use" in Claude? Is it just a fancy name for reading screenshots?**

Reading the screen is only one part of it. Computer use is a beta feature included in Anthropic's new Claude models, and it lets developers direct Claude to operate a computer the way a person does. That covers four kinds of activity: interpreting what appears on the screen, moving a cursor, clicking, and inputting text. So Claude can look at an interface and also act on it. It is currently offered only to Anthropic's commercial customers through the Anthropic API, where a developer has to build and enable it.